# The records inside a matter workspace

In the regulatory-legal plugin of anthropics/claude-for-legal, the matter-workspace skill gives each client engagement, called a matter, its own folder named by a slug. Two files in that folder follow fixed templates: `matter.md` describes the matter, and `history.md` logs what happens to it.

The `matter.md` template begins with a work-product header. That header differs by the user's role and comes from the plugin config's `## Outputs` and from `## Who's using this` in the practice-level CLAUDE.md. A title and four fields follow:

```markdown
# Matter: [Client] — [short description]

**Slug:** [slug]
**Opened:** [YYYY-MM-DD]
**Status:** active
**Confidentiality:** [standard / heightened / clean-team]
```

Six sections make up the body. Parties names the client and the counterparty. Matter type gives a category with a one-line rationale. Key facts runs 2–5 sentences and includes what makes the matter different from the default playbook. Matter-specific overrides holds any deviation from the practice-level playbook that applies to this matter and only this matter. Related matters lists connected slugs. Notes on confidentiality comes last: for a heightened or clean-team matter, it explains the reason for that level, says who may see the matter files, and states whether cross-matter context (reading across matter folders) is permissible even if the setting is globally on.

The `history.md` file is an append-only event log with the most recent entry at the top. The skill seeds it with one dated entry:

```markdown
## [YYYY-MM-DD] — Matter opened

Intake completed. Slug: `[slug]`. Status: active.
```

That entry also has room for initial context worth preserving beyond `matter.md`.